A paralegal wonders how a drafted AI policy could reflect her own team's approvers and banned uses, and whether it matters that she is not a lawyer.

The policy-starter skill (ai-governance-legal plugin, Anthropic's claude-for-legal repository) draws on six sections of the practice profile, the plugin's CLAUDE.md file about the team:

- `## Company profile`: AI role (Builder, Deployer or Both), regulatory footprint, external commitments, practice setting.
- `## Use case registry`: what is approved, conditional or a red line.
- `## AI policy commitments`: what a prior or current policy says.
- `## Vendor AI governance`: what the team already requires from vendors.
- `## Governance team and escalation`: who approves and who escalates.
- `## Who's using this`: the lawyer or non-lawyer role.

Her role does matter. The last section governs the draft's header and its "adopt this" framing.